Support leads at a home-appliance brand tweak their troubleshooting assistant by hand in a web form, while a release pipeline pushes a separate warranty-lookup assistant from files under source control. Should both paths check for intervening edits?

Agent updates in Claude Managed Agents (beta) accept an optional `version`, which makes the update apply only if the agent hasn't moved on. The web form is an interactive caller, and sending `version` is the recommended default there. The pipeline is a declarative apply loop that owns its agent, like a CI job syncing checked-in agent definitions, so omitting `version` fits.

Omitting it has consequences. If two concurrent updates set the same field or the same `metadata` key, the later value is kept and neither caller sees an error. A request can also fail with a 429 error when too many writes reach the agent at once.